**Wrapping a Native Library for .NET with C++/CLI**

The Zoom Video SDK for Windows is a C++ library, and .NET applications reach it through a wrapper written in C++/CLI, which joins native code to managed code. The video-sdk/windows skill in the partner-built Zoom plugin (in Anthropic's knowledge-work-plugins GitHub repository) lists a set of wrapper patterns and presents them as applicable to any native library, not only Zoom's.

Two patterns govern references across the boundary. Holding native objects as `void*` pointers hides native types from managed headers. In the opposite direction, `gcroot<T^>` prevents the garbage collector from collecting a managed reference that native code is holding.

Cleanup and data transfer have patterns of their own. A wrapper class defines both a destructor, written `~Class()`, and a finalizer, written `!Class()`, and the pair provides IDisposable cleanup. Arrays and buffers are converted with `pin_ptr` together with `Marshal::Copy`.

The last two patterns concern images and threads. According to the skill, `LockBits` manipulates images 100x faster than SetPixel. Thread marshaling depends on the UI framework: WinForms uses InvokeRequired, and WPF uses the Dispatcher.

The skill's two .NET integrations of the Zoom Video SDK rest on such a wrapper. A WinForms app pairs it with the Raw Data Pipe, through which the app receives YUV frames, then converts YUV to Bitmap and relies on InvokeRequired. A WPF app keeps the same wrapper and adds a Bitmap-to-BitmapSource conversion, the Dispatcher and Freeze().